Does the product depend on users reading exact text, or interacting directly with the agent, while a task is still running? If the Claude Fable 5 agent only reports routine progress, the answer is no, and the summaries that the model writes itself usually do the job. If the answer is yes, the agent should get a tool that displays its input word for word mid-task, along with system prompt language directing Claude Fable 5 to call it between tool calls and solely for user-facing content. That tool is `send_to_user`.